Kenji charts how many artifacts his company's developers produce in Claude Code. The line sits at zero through July and early August 2026, then jumps, and he suspects a bug in his pipeline.

The zeros are expected. His chart reads `claude_code_metrics.core_metrics.artifacts_created_count` from the Claude API's beta List User Activity endpoint (`GET /v1/organizations/analytics/users`), which serves Claude Enterprise organizations through an API key with the `read:analytics` scope. The field is counted from 2026-08-17 and shows 0 on earlier days, so Kenji should start the chart on that date.

An artifact counts once, on the day a Claude Code session first saves it. Because each creation belongs to exactly one day, the per-day counts never overlap. In date-range mode, which `starting_date` enables, their sum over the window is therefore the exact count of distinct creations in it.